Bookstores on two continents use a startup's recommendation assistant, which reaches Claude through the US multi-region, EU multi-region and Global endpoints on Google Cloud. The startup wants to hold retained prompts itself and needs to know how many buckets to create, and where.

Under Enterprise Frontier Safeguards (EFS) on Claude models on Google Cloud (Google managed), in beta (Preview), a region is a group of endpoints. Every region in use gets its own bucket in a set location, so this startup needs three:

| Region | Endpoints | Bucket location |
| --- | --- | --- |
| `us` | US multi-region | `us-west3` |
| `eu` | EU multi-region | `europe-west4` |
| `global` | Global | `us-east4` |

Each bucket name has to be globally unique. Neither the name nor the location can be changed afterward, so the team settles both before creating anything. Using a regional endpoint means asking the Anthropic account team first.